# Design note: a dashboard of agent proxy rules built on the Compliance API

**Goal.** Show, for each Claude Code agent proxy profile, the rules that were created for sessions' outbound requests, using `ccr_agent_proxy_rule_created` activities from `GET /v1/compliance/activities`.

**Sorting.** Rows are sorted by `priority` in ascending order. This mirrors evaluation within a profile, where the smallest number goes first and the first rule that matches settles the request.

**Protocol filter.** The dropdown offers the six `protocol` values, each a kind of connection: `http`, `mysql`, `postgres`, `ssh`, `tcp` and `unspecified`.

**Host search.** The activity records patterns canonically, in lowercase and with internationalized names ASCII-encoded (`api.example.com`, `*.example.com`). The search box converts input the same way before comparing. Because `hosts` is optional, a missing array must not break the row.

**Truncation badges.** An activity includes up to 100 hosts, and `hosts_truncated` is true when more were configured. Such rows get a "partial list" badge, and search results note that a miss on them is inconclusive. `ports_truncated` drives the same badge on the ports column.

**Scope columns.** `path_pattern_count` counts the prefixes or regular expressions that restrict paths, so the value `0` is rendered as "all paths" and never as "none". When `has_condition` is true, the row states that a custom expression narrows the rule further than its hosts, ports, methods and paths suggest. A marker appears when `injects_credential` is true, meaning that allowed requests receive a managed credential.

**Profile timeline.** Above the table, a strip lists `ccr_agent_proxy_profile_updated` activities. Each entry prints the names in `updated_fields`, for instance `display_name` or `github_installation_permissions`, under the label "included in this update". That array is optional too, so entries without it show no field names.